**Is network access configured on the agent or somewhere else?** I looked through the properties for `Agents.Create` in the C# SDK hoping to lock down networking for Claude Managed Agents.

Limited networking is set on the environment. In the beta call `client.Beta.Environments.Create`, `Config` takes a `BetaCloudConfigParams`, and its `Networking` property takes a `BetaLimitedNetworkParams`:

```csharp
using Anthropic.Models.Beta.Environments;

var environment = await client.Beta.Environments.Create(new()
{
    Name = "my-dev-env",
    Config = new BetaCloudConfigParams { Networking = new BetaLimitedNetworkParams() },
});
```

The limited network has three optional settings: `AllowedHosts`, `AllowPackageManagers` and `AllowMcpServers`. Set each of them only if the job needs it, and otherwise leave the object empty as shown. A session uses this environment through `EnvironmentID = environment.ID`.